**`approval_state` and `customers`**

`approval_state` and `customers` are two required fields that `ncr-writeup` writes to the quality register record in Anthropic's claude-for-manufacturing plugin. `approval_state` is copied from the NCR (nonconformance report) at the time of writing and is `draft`, `approved` or `rejected`. `customers` is a list of strings naming the affected customers from containment; when no parts reached a customer, it is an empty list.

```yaml
customers: ["Example Hydraulics"]
approval_state: approved
```